**Q: I already saved our private-network site in Claude Desktop's built-in browser, so why is Claude asking permission again? I thought `mcpPersistentAlwaysAllowEnabled` only touched MCP tools.**

That setting reaches the browser too. Claude Desktop v6.28899.2 (2026-11-19) changed `mcpPersistentAlwaysAllowEnabled` in third-party deployments: when it was `false`, Claude asked again before it read or acted on a saved private-network site in the built-in browser.

So if your organization has the key set to `false`, the repeated prompt is the expected result of that release and doesn't mean the saved site was ignored by mistake. The same `false` value also turns off the "Allow for all tasks" choice for tools of a plugin's remote MCP server.